Six weeks into using a Claude-powered crossword and trivia writer, a magazine publisher has found no readable conversations in the cloud storage it set up for the vendor. The vendor concludes that nothing it adds to requests could have reached the publisher.

The empty result is expected. With Enterprise Frontier Safeguards (EFS) on Claude Platform, a customer's own bucket receives Transcripts, which are readable copies of prompts and responses, only for requests that lead to a Safety Case. A request with no Safety Case produces no Transcript.

The vendor's conclusion goes too far, though. The publisher holds the bucket and its editors send requests, and a customer in that position might infer text the vendor adds to those requests even with no Safety Case. That covers the system prompt, tool definitions, and tool results, so the vendor should keep secrets out of them.